An M&A deal team asking "what's left to close" needs a current list of open items, a view of the critical path and a count of days remaining. New items also keep arriving as diligence findings and schedule builds turn them up. Anthropic's claude-for-legal repository handles this job with the closing-checklist skill in its corporate-legal plugin, which adds those incoming items to the list and reports what is blocking. Other intended triggers are "closing checklist", "checklist status", "add to the checklist" and a scheduled status pull. The command is:

```
/corporate-legal:closing-checklist
```